Amara wrote a Claude Code plugin for an in-house programming language and capped how long its language server may take to come up. On slower laptops, code navigation fails a few times and then stops working for the rest of the session.

Her cap is the `startupTimeout` field in the LSP server's `.lsp.json` or `lspServers` entry. When the server misses that deadline, the waiting request fails and Claude Code stops the server. The next request triggers a restart, up to `maxRestarts` times, three by default. Once the last restart also times out, or whenever `restartOnCrash` is `false`, the server stays stopped until someone runs `/reload-plugins`.

Affected users can run `/reload-plugins` to bring it back. For a lasting fix, Amara can omit `startupTimeout` and set `requestTimeout` above the time the server takes to answer the initialize request.